**Questions and answers: ClickHouse Best Practices for JavaScript developers**

*Which skills come with the ClickHouse Best Practices plugin?*
Its listing in Claude's marketplace shows six: clickhouse-js-node-coding, clickhouse-js-node-rowbinary, clickhouse-best-practices, clickhouse-architecture-advisor, chdb-sql and chdb-datastore. The first two are the ones aimed at Node.js and JavaScript work.

*What does clickhouse-js-node-coding cover?*
It is for writing idiomatic application code with `@clickhouse/client`, the ClickHouse Node.js client. Its description says to use it whenever a user is building against that client, and the tasks it names include configuring the client and pinging.

*What does clickhouse-js-node-rowbinary produce?*
It generates TypeScript/JavaScript code that handles ClickHouse RowBinary streams for the ClickHouse HTTP server.

*Does the RowBinary skill only decode?*
No. The code it generates reads and decodes RowBinary streams, and it also writes and encodes them, so the skill applies whether a user wants to parse that format or produce it.

*How do the two JavaScript skills differ?*
One is organized around a client library and the other around a stream format. A request to set up `@clickhouse/client` in an application fits clickhouse-js-node-coding, while a request for TypeScript that encodes a RowBinary stream fits clickhouse-js-node-rowbinary.

*What does the Verified label on the listing mean?*
Verified is the plugin's developer tier. Plugins with that tier come from developers whose identity Anthropic has verified.